### Debugging is over, the chat goes on, and the prompt is cached

*A long session began with hard troubleshooting and is now mostly quick follow-ups. What are my options for changing how much Claude reasons?*

Adaptive thinking on the Claude API, in which Claude determines whether and how much to think per request, gives you two. When the right depth changes partway through a cached conversation, as yours has, use per-message effort.

When just one turn differs, steer it from the user message. End the message with `Answer directly without deliberating.` for less thinking or `Please think hard before responding.` for more. The cached prompt stays as it is. Take care on Claude Sonnet 5.6, where asking for a direct answer can cause mistakes in multistep calculations.